**Making Claude Code developers use an API key with Console**

An organization may want every Console sign-in to Claude Code to rely on an API key, with no developer signing in through a keyless OAuth token. The control for this lives in Claude Console. A person with the organization's Admin role opens its Security page and switches off **Allow signing in to apps without an API key**. The Admin role has to be held in the same Console organization whose setting is being changed.